Jess, a marketing analyst at an online pet store, copies a weekly readout prompt that points Claude to "metric-definitions.md in the Marketing folder in Drive." Her company has no folder by that name, and her own definitions file sits on her laptop.

The prompt is meant for a scheduled task, work that Claude runs on a regular schedule. The folder and file names in such a prompt have to be ones that Claude can open through the user's connectors. A connector gives Claude access to a tool the team already uses, such as Google Drive, and Claude works through the user's account with the same access she has.

Jess connects Google Drive, keeps her metric definitions in a Drive folder that her account can open, and replaces the example names in the prompt with her real folder and file names before scheduling the task.